# Prompt review: asking Claude for a vendor comparison

**Draft under review**

> I've uploaded three payroll proposals. Compare them.

**Comments**

*The draft leaves the decision undefined.* Claude saves the buyer from reading multiple PDFs, tracking different pricing structures, sorting included features from add-ons, and hunting for contract differences in fine print. The buyer still has to tell Claude what matters for the decision.

*Add the deadline and the audience.* Claude Academy's example prompt says that the decision is due by Friday and that the comparison will be presented to the CFO.

*List the dimensions.* That same prompt names base monthly costs and fees, onboarding timelines, contract lengths and terms, key feature differences, and support options.

*Ask for warnings.* It requests flags for hidden fees, concerning contract terms and major feature gaps.

*Set a design bar.* Cues such as "expert-grade execution" and "surgical precision and craft" push Claude toward stronger execution than its default output.

**Revised prompt**

> I'm evaluating three payroll providers and need to decide by Friday. Compare base monthly costs and fees, onboarding timelines, contract lengths and terms, key feature differences, and support options in a side-by-side spreadsheet for our CFO. Flag hidden fees, concerning contract terms and major feature gaps. Think: professional not playful, expert-grade execution, and surgical precision and craft.

**Reference result**

In the Claude Academy payroll example, Claude returned a spreadsheet with four tabs: Pricing Comparison, Features Matrix, Contract Terms, and Integration & Support. The Features Matrix set what was included against paid add-ons.